**Turning a Bedrock agent's memory tools on or off by default**

Whether Claude has the memory tools available by default, for a Managed Agents agent on Amazon Bedrock managed with the Anthropic Terraform provider, comes down to a single Boolean whose default is true. Deleting that line from your configuration does not change the setting, because the current value is kept. The value can be reset, however, if you edit the list entry or move it. On `anthropic_beta_bedrock_agent`, this Boolean is `tools.memory_toolset_20261030.default_config.enabled`.

```terraform
tools = [{
  memory_toolset_20261030 = {
    default_config = { enabled = true }
  }
}]
```